**Q: My Claude Code Elicitation hook printed both `"decision": "block"` and `"action": "accept"`. Which one wins?**

The block wins. An `Elicitation` hook responds to an MCP server's request for user input, and a top-level `"decision": "block"` is one of its ways to decline. It overrides any `action` in the same output, so this JSON declines even though it contains an `accept`:

```json
{
  "decision": "block",
  "hookSpecificOutput": {
    "hookEventName": "Elicitation",
    "action": "accept",
    "content": { "username": "alice" }
  }
}
```

The MCP server gets the same `decline` as from `"action": "decline"`. Check your version if you see otherwise: Claude Code ignored a top-level `decision` from these hooks from v2.1.105 until the fix in v2.1.284.